**What exactly goes into the bundle for `CURL_CA_BUNDLE` and `GIT_SSL_CAINFO`? Our developers already name a CA file in git and pip.**

For local Code sessions in Claude Desktop on 3P (third-party inference) on macOS, the PEM file holds the contents of `/etc/ssl/cert.pem` followed by every private CA certificate that `curl`, `git`, `pip`, and Python's `requests` library need. Store it under `/Library/Application Support/ClaudeCode/`, where every user of the device can read it and only administrators can change it.

Once both variables are set in the `env` block of Claude Code managed settings, those tools use this file in place of a CA file named in git's `http.sslCAInfo` setting, in pip's own settings, or on a `requests` session. Any private CA your developers rely on through those settings must therefore be in the new file.